**Q: Our desktop team keeps mentioning a "bootstrap server" for Claude Desktop. What is it, and does Anthropic run it?**

Your organization runs it. A bootstrap server for Claude Desktop is an HTTPS endpoint that you host yourself. It authenticates each user against your identity provider and then sends back that particular user's configuration as JSON. The JSON uses the same managed-configuration key names that Claude Desktop's configuration reference defines, so the server works as a per-user source of managed settings. Because the response can carry inference credentials, the endpoint is fully trusted by the app and needs to be secured accordingly.